Choosing what happens after a privacy gap analysis is left to the lawyer, who is shown a decision tree of next steps. Its five default branches (draft the X, escalate, get more facts, watch and wait, something else) are "a starting point, not a lock-in" and get tailored to the analysis just completed. The tree follows `## Outputs` in the plugin's CLAUDE.md and concludes the output of reg-gap-analysis, a skill in the privacy-legal plugin of Anthropic's claude-for-legal repository.